**Allowlisting under Centralized Management**

If your Enterprise plan or Console organization uses Centralized Management, or is in the middle of setting it up, listing only its own UUID in the proxy's allowlist for Claude leaves one value out. Look under Settings > Organization in Console, or Organization settings > Organization and access in Claude, and add what you find to `anthropic-allowed-org-ids`. The value that Tenant Restrictions also need here is the parent organization ID.